**Messages between sessions can raise Claude Code usage**

An idle Claude Code session can start a new turn without any input from you when one of your other sessions sends it a message. Each such delivery makes Claude read the whole context of the receiving session, which adds up in a session that has run for hours. To have those incoming messages held back instead, give `crossSessionInbound` the value `hold`.